Priya builds an internal assistant for a logistics company. She has written a folder of instructions that describe how her team formats shipment reports, and so far she has copied the text around by hand whenever a colleague needs it. She wants to register the folder once through the API and get back an object that she can refer to by ID.

The Claude API has an endpoint for this, called Create Skill. It belongs to the beta part of the API reference. Priya sends a `POST` request to `/v1/skills`, which on the Claude API means `https://api.anthropic.com/v1/skills`, with her files attached. The folder needs a `SKILL.md` file at its root. A successful call creates the Skill and returns a `BetaSkill` object, whose `id` identifies the new Skill.